**Q: I'm reading the RTMS bot sample in the Zoom plugin. My guess is that the signaling socket has to be up before the media socket gets opened. Is that how it's ordered?**

Yes. In the RTMS (Real-Time Media Streams) bot example from the Zoom plugin in Anthropic's knowledge-work-plugins repository, the `connect()` method of `ResilientRTMSConnection` awaits the signaling WebSocket first. It then passes that socket to the media connection, and only afterwards installs the reconnection handlers. A failure gets logged and rethrown, so the caller sees it.

```javascript
async connect() {
    try {
        this.signalingWs = await connectSignalingWithRetry(
            this.rtmsInfo.signalingUrl,
            this.rtmsInfo.sessionKey
        );
        
        this.mediaWs = await connectMediaWithRetry(
            this.rtmsInfo.mediaUrl,
            this.signalingWs
        );
        
        this.setupReconnectionHandlers();
        
    } catch (error) {
        console.error('[RTMS] Initial connection failed:', error);
        throw error;
    }
}
```